**Tool output goes in an assistant message, right?**

*The tool acts on Claude's behalf, so I assumed its output belongs to the assistant role. I'm using Go with the Messages API.*

It belongs in a user turn. The Anthropic Go SDK gives you two helpers for this. `anthropic.NewToolResultBlock(id, content, isError)` builds a `tool_result` block, where `id` is the ID of the `tool_use` block that you are answering. `anthropic.NewUserMessage(blocks...)` then wraps the results as a user message:

```go
toolResults := []anthropic.ContentBlockParamUnion{}
// for each tool_use block:
toolResults = append(toolResults,
    anthropic.NewToolResultBlock(block.ID, result, false))
// after all blocks are handled:
messages = append(messages, anthropic.NewUserMessage(toolResults...))
```

Because `NewUserMessage` is variadic, all results from one response travel in a single turn. If `toolResults` ends up empty, leave the loop instead of sending an empty user message.